Mark Pike, Associate General Counsel at Anthropic, advises lawyers who are adopting AI to start with pain points rather than technology. "Don't start with 'what can AI do?'" he said in a December 2025 Anthropic article. "Start with 'what do we wish we didn't have to do?'" The article pairs his advice with questions for a team to ask itself about its busiest work, what drains its energy and what feels repetitive.